Tool type determines which charges can apply to a Claude API request. With client-side tools, which the developer's application runs, pricing is the same as for any other request: total input tokens, including those in the `tools` parameter, plus the output tokens generated. With server-side tools, which run on Anthropic's infrastructure, those token charges still apply, and additional charges based on the specific tool's usage can be added. Web search is one example, since it charges per search performed.